A logistics company has two agent deployments on its own hardware. One is a standalone process that reconciles shipping manifests, and the other lives inside a web server that receives webhooks. The developer assumed the SDK would react to stop signals in both.

For self-hosted workers in Claude Managed Agents (beta), the SDK's `EnvironmentWorker`, the helper that claims and runs sessions, installs no signal handlers. The wiring depends on where it runs:

- **As its own process:** write a signal handler for SIGTERM and SIGINT, and cancel the worker from it.
- **Inside a webhook server:** cancel the worker from the server's own shutdown hook. The worker must not take over the server's signals.

Cancellation is what makes the worker shut its running session down before exiting. A process that is killed runs no teardown.